Two administrators at a cruise line share a web console for deciding which crew groups may use each plugin. Its "save all" button fires one request per ticked group at the same moment, and a few fail even on a quiet day.

These are installation-setting writes in the Plugins API for Claude Enterprise:

```
POST /v1/organizations/plugins/{plugin_id}/installation_settings/{target}
```

When several arrive at the same time for one plugin, some can be answered with `503` and the header `x-should-retry: true`. This happens separately from the rate limits, so staying under 60 writes per minute does not prevent it.

The console's backend should keep one queue per `plugin_id` and send that plugin's writes one at a time. Any write refused with `503` and `x-should-retry: true` is safe to send again after a second or two.